When a member's per-user spend limit was raised through an automatically approved increase request, three details are reported: when the raise expires, what the revert will do, and which request set the limit. They appear as `expires_at` (a datetime like `"2019-12-27T18:11:19.117Z"`, possibly already past), `reverts_to` and `spend_limit_increase_request_id` (a tagged `slir_...` ID). The Claude API's beta List Effective Spend Limits endpoint, `GET /v1/organizations/spend_limits/effective`, limited to Claude Enterprise organizations, groups them in each row's `auto_raise` object. That field is `null` for rows with no such raise.